**After splitting an Agent Skill into several files, what stays in the main one? A concrete case would help.**

Anthropic's PDF Skill example keeps two things in the body of `pdf/SKILL.md`: an overview and a quick start. The Python quick start uses `pypdf`:

```python
from pypdf import PdfReader, PdfWriter

# Read a PDF
reader = PdfReader("document.pdf")
print(f"Pages: {len(reader.pages)}")

# Extract text
text = ""
for page in reader.pages:
    text += page.extract_text()
```

The overview does the routing. For advanced features, JavaScript libraries and detailed examples, it directs Claude to `./reference.md`. When a PDF form needs filling, it tells Claude to read `./forms.md` and follow the instructions there. The essential operations stay in the main file, and the two bundled files load only when needed.